The `enable_*` config switches in `anthropics/commerce-agents` turn off a system that a business lacks entirely:

```
ShoppingAgentConfig: enable_cart, enable_orders, enable_policies, enable_fulfillment
MerchantAgentConfig: enable_listing_edits, enable_inventory, enable_pricing, enable_campaigns
```

Turning one off removes that system's tools and prompt lines on every path the agent can run on. Under the rules of the commerce-builder command `/scaffold-commerce-agent`, the matching backend method also raises `NotImplementedError`, so that nothing calls it by accident.